While fixing a mobile app, Sofia keeps a browser tab open only to check on the pull request for the branch she is working on. She would prefer to see its state in the terminal where she already runs Claude Code.

Claude Code shows a badge in the prompt footer for the current branch's open pull request or merge request, and a colored underline on the badge indicates its status. The Boolean global config key `prStatusFooterEnabled` governs the badge and defaults to `true`, in which case the footer shows it under Claude Code's PR review status conditions.

If Sofia sees no badge, she can check the **Show PR status footer** row in `/config`, or set the key in `~/.claude.json`. Claude Code ignores it in `settings.json`.

```json
{
  "prStatusFooterEnabled": true
}
```